Priya, a data engineer, has connected Claude Code, Anthropic's agentic coding tool, to an MCP server that her team runs. A colleague mentions that the server also offers skills, and Priya wants to know whether she can use them and how she would tell them apart from the ones she wrote herself.

Claude Code 2.1.332 added skills from MCP servers as a beta feature. To find them, she opens the `/` menu and looks for entries in this form:

```
server:skill
```

The part before the colon names the server, and the part after it names the skill. Her own skills are unaffected by the naming, because other skills keep their names. Only the ones that come from an MCP server carry the prefix. Priya notes the beta label before she tells the rest of her team about it.